An online tutoring service routes students' math questions to different Claude models by difficulty. Each answer should be checked by actually running the calculation, so the developer needs to know which models can go in the routing table.

The fitting feature is the Claude API code execution tool, which lets Claude run Bash commands and work with files in a sandboxed container. It supports these models:

- Fable: `claude-fable-5-2`, `claude-fable-5-1`, `claude-fable-5`
- Mythos: `claude-mythos-5-2`, `claude-mythos-5-1`, `claude-mythos-5`, `claude-mythos-preview`
- Opus: `claude-opus-5-6`, `claude-opus-5-5`, `claude-opus-5`, `claude-opus-4-8`, `claude-opus-4-7`, `claude-opus-4-6`, `claude-opus-4-5-20251101`
- Sonnet: `claude-sonnet-5-6`, `claude-sonnet-5-5`, `claude-sonnet-5`, `claude-sonnet-4-6`
- Haiku: `claude-haiku-5-5`, `claude-haiku-4-5-20251001`

He can fill every tier of the table from this list, for example `claude-haiku-5-5` on one route and `claude-opus-5-6` on another. Any model chosen from it can run the check in the sandbox.